Dice, according to its own listing in the Claude Marketplace, has more than 30 years of specialization in tech jobs only. The listing says that Dice covers every tech discipline, naming AI/ML and cybersecurity as the ends of that range, and that its jobs come from companies of all sizes. These are Dice's claims about the job database that its Claude integration searches.